**Capacity planning for a cutover to the newest Claude Fable model**

Teams that have sent traffic to both Claude Fable 5 and Claude Fable 5.1 were drawing on one shared allowance. That allowance does not extend to `claude-fable-5-2`. Before pointing production requests away from `claude-fable-5-1`, look up what applies to the new model. The item to check is the Claude Fable 5.2 rate limit, which is separate from the one that the two earlier models share.